**Sanity check on my count: how many actions belong in a Deny that fully closes both files and batches for a Claude Platform on AWS workspace?**

Nine: four for files and five for batches, all in the `aws-external-anthropic` IAM namespace. If your statement has only the two `Create` actions, it blocks creation and nothing further.

```json
{
  "Effect": "Deny",
  "Action": [
    "aws-external-anthropic:CreateFile",
    "aws-external-anthropic:GetFile",
    "aws-external-anthropic:ListFiles",
    "aws-external-anthropic:DeleteFile",
    "aws-external-anthropic:CreateBatchInference",
    "aws-external-anthropic:GetBatchInference",
    "aws-external-anthropic:ListBatchInferences",
    "aws-external-anthropic:CancelBatchInference",
    "aws-external-anthropic:DeleteBatchInference"
  ],
  "Resource": "arn:aws:aws-external-anthropic:us-west-2:123456789012:workspace/wrkspc_01AbCdEf23GhIj"
}
```

This is the complete lockdown for a workspace that must never hold files or batches. Use your workspace's ARN in `Resource`, and attach an Allow policy such as `AnthropicInferenceAccess` beside it, because the Deny alone grants no permissions.